**Where does `eager_input_streaming` go: on the request, or inside the schema?**

Neither. In the Claude API it's a top-level field of an individual tool definition, next to `name`, `description` and `input_schema`. It turns off input buffering for that one tool when the request is streamed:

```json
{
  "name": "write_file",
  "description": "Write text to a file",
  "eager_input_streaming": true,
  "input_schema": {
    "type": "object",
    "properties": {
      "path": {"type": "string"},
      "contents": {"type": "string", "description": "Full file contents"}
    },
    "required": ["path", "contents"]
  }
}
```

Here the `contents` parameter of `write_file` holds a whole file, which is the kind of input that would otherwise be held back until fully generated. If you define several tools of your own, add the field to each definition separately.